**Moving a Fable 5.2 workload to batches or a cloud provider**

*Our nightly job sends `fallbacks` so that declined Claude Fable 5.2 requests get re-run on another model. We're weighing the Batches API against Vertex AI or AWS. Does the parameter come along?*

It does not come along to most of those. Refusal fallbacks are a beta feature of the Claude API's Messages endpoint, and elsewhere the situation is:

- **Batches API:** rejects the `fallbacks` parameter, so remove it from batch requests.
- **Amazon Bedrock, Vertex AI and Microsoft Foundry:** the parameter is unavailable.
- **Claude Platform on AWS:** Anthropic's documentation does not list it there, so support is unconfirmed.

A request to `claude-fable-5-2` without `fallbacks` simply stops when the safety classifiers decline it.